On Monday morning, the operations lead of a bike rental chatbot switched its Claude Platform workspace from one Amazon S3 bucket to another. By lunch, objects were landing in the new bucket, and a cleanup script was queued to delete the old one that evening.

The script should be cancelled. The workspace uses customer-owned storage with Enterprise Frontier Safeguards (EFS, in beta), and a bucket move under EFS takes effect with a delay. Sealed Safety Data, which Anthropic writes under `slab/` or `safeguards-data/slab/`, can keep arriving in the old bucket for a while. Objects appearing in the new bucket don't prove that the old one has stopped receiving writes.

Deleting the old bucket early can lose new data, and so can removing Anthropic's access to it early. Both stay until everything in the bucket is past the retention period and the bucket is no longer listed under **Storage destinations**.